**How to set up the Claude Cookbook insurance ticket classifier in Python**

These steps prepare an environment for "Classification with Claude", the Claude Cookbook guide published on May 19, 2024, which builds a classifier for insurance support tickets with the Anthropic Python SDK.

**1. Check the prerequisites.** You need Python 3.11+ and basic familiarity with it, an Anthropic API key, and an understanding of classification problems. A VoyageAI API key is optional, because the embeddings that the guide uses are pre-computed.

**2. Install the packages.** Run this line in a notebook cell:

```python
%pip install -U anthropic voyageai pandas numpy matplotlib scikit-learn
```

**3. Create the client and name the model.** The guide uses `claude-haiku-5-5`.

```python
import os
import anthropic

MODEL = "claude-haiku-5-5"
client = anthropic.Anthropic(
    # This is the default and can be omitted
    api_key=os.getenv("ANTHROPIC_API_KEY"),
)
```

The client reads the `ANTHROPIC_API_KEY` environment variable by default, so you can drop the `api_key` argument as long as that variable holds your key.

**4. Locate the data.** Two tab-separated (TSV) files drive the project. `./data/train.tsv` holds 68 labeled examples, which become the pool for retrieval-augmented generation (RAG), the technique of retrieving similar labeled tickets and giving them to Claude as context. `./data/test.tsv` holds another 68 examples, which are used to evaluate each classification approach.

```python
import pandas as pd

test_df = pd.read_csv("./data/test.tsv", sep="\t")
train_df = pd.read_csv("./data/train.tsv", sep="\t")
```

The tickets in both files are synthetic: Claude 3 Opus generated the problem definition, the data and the labels.